A software company gives each of its helpdesk products a separate Claude Platform workspace. All of them must move from one Amazon S3 bucket to another, and the operations developer would rather script the change than click through every workspace.

The Admin API supports this for customer-owned storage with Enterprise Frontier Safeguards (EFS), which is in beta. After creating the new bucket with its own CloudFormation stack or Terraform folder, the script registers the bucket and activates it. Then, for each workspace that uses the old bucket, it sends the attach request, which sets a workspace's bucket, with the new bucket's ID.

One more field needs a check. A workspace can also send Transcripts and Safety Cases to a bucket through `transcripts_storage`. If that field names the old bucket, the script sets it to the new bucket's ID in the same request. The script doesn't detach the old bucket first.